With an Anthropic API key stored in `ANTHROPIC_API_KEY`, a skill ID in `SKILL_ID` and a version in `VERSION`, one curl command fetches a skill version's zip archive directly from the Claude API:

```bash
curl https://api.anthropic.com/v1/skills/$SKILL_ID/versions/$VERSION/content \
    -H 'anthropic-version: 2026-10-21' \
    -H "Authorization: Bearer $ANTHROPIC_API_KEY"
```

The key rides in the `Authorization` header after the word `Bearer`. This GET request is the beta Download Skill Version Content operation.